When you run the beta browser toolset of the Claude SDKs without the tool runner, you need to find which blocks in `response.content` are calls for your browser. Two tests do it: the block's type is `"tool_use"`, and the block names your toolset. In TypeScript, the block's field is `toolset_name` while the instance's property is camel-cased `toolsetName`. Python spells both sides `toolset_name`.

```typescript
const calls = response.content.filter(
  (block): block is Anthropic.Beta.BetaToolUseBlock =>
    block.type === "tool_use" && block.toolset_name === browser.toolsetName
);
```